With a team of three and dozens of accounts, the finance manager of a regional bakery wonders whether every account really needs checking each month or whether small ones can be skipped entirely. The completeness practice in the reconciliation skill of Anthropic's finance plugin answers both questions. All balance sheet accounts should be reconciled on a defined frequency, so none is dropped. The frequency depends on materiality: monthly for material accounts and quarterly for immaterial ones. The manager can sort the account list into those two groups and schedule the work accordingly, which lightens the monthly load without leaving any account unreconciled. Because the skill does not provide financial advice, qualified financial professionals should review the reconciliations before they are signed off.